Three things help Claude Opus 5 avoid leaked tool calls and leaked tags when an integration has to run with thinking disabled. The model needs explicit permission to speak before a call ("you may say a brief sentence first"). It needs an alternative to forcing a call when no tool fits the user's request ("say so instead of guessing"). It also needs a general rule excluding "internal or system XML tags," worded without naming thinking tags. Placed together, these form a single combined instruction that mitigates both occasional artifacts.